Rafael teaches an evening coding class, and his students cannot picture how a sentence turns into numbers before a passage is picked for Claude. Long lists of decimals on the projector only confuse them further.

Claude Academy's walkthrough of retrieval-augmented generation (RAG) offers a simpler illustration of embeddings, the numerical representations of text. It imagines a perfect embedding model that always returns exactly two numbers. The first says how much the text talks about the medical field, and the second says how much it talks about software engineering. A medical research chunk gets [0.97, 0.34]: very medical, yet somewhat software-related because it mentions a "bug". A software engineering chunk gets [0.30, 0.97]: very software-focused, with a medical component because "infection vectors" has medical connotations. Rafael should tell the class that this model is imaginary, made up to keep the concept clear.